How does a link become image input for Claude? In TypeScript, using `@anthropic-ai/sdk`, the link is placed in the `url` field of an image block's `source`, and the source's `type` is set to `"url"`. That block comes first in the user message's `content` array, and the prompt comes after it as a separate text block. The Claude API calls this a URL image source, and the array below is passed inside `messages` on `client.messages.create`.

```typescript
{
  role: "user",
  content: [
    { type: "image", source: { type: "url", url: "https://example.com/image.png" } },
    { type: "text", text: "Describe this image" },
  ],
}
```